**More rows than the page size**

Deepak's nightly job pulls spending caps for a Claude Enterprise organization. He asked for 50 per page and added an assertion that no page exceeds 50 rows. The assertion failed on the first run, when 120 rows came back.

Nothing is broken. List Effective Spend Limits (`GET /v1/organizations/spend_limits/effective` in the Claude API) paginates by member. The `limit` query parameter caps the number of members per page, with a default of 20, a minimum of 1 and a maximum of 1000. One member can have several period rows, and those rows never split across pages, so a page may carry more rows than `limit`.

```bash
curl "https://api.anthropic.com/v1/organizations/spend_limits/effective?limit=50" \
    -H 'anthropic-version: 2026-10-21' \
    -H "Authorization: Bearer $ANTHROPIC_API_KEY"
```

Deepak should count distinct members instead of rows. The endpoint supports Claude Enterprise organizations, not Claude Console ones.